**Which method takes `fallbacks` in the Python SDK when I also want streaming?**

Use the beta Messages method, `client.beta.messages.create`. Server-side fallback, which has the Claude API retry a refused request on another model within the same call, is a beta feature. Alongside the usual `model`, `max_tokens` and `messages`, the call needs three arguments: `fallbacks="default"`, the beta header in `betas`, and `stream=True`.

```python
client = anthropic.Anthropic()

stream = client.beta.messages.create(
    model="claude-opus-5-6",
    max_tokens=1024,
    fallbacks="default",
    messages=[{"role": "user", "content": "Explain integer overflow bugs in C."}],
    betas=["server-side-fallback-2026-07-01"],
    stream=True,
)
```

Loop over `stream` to receive events. The model must be one that supports the feature, as `claude-opus-5-6` does, and a `refusal` stop reason remains possible.